**A one-page picture of a trial's design**

To convey an overview of a study's design at a glance, a protocol writer can supply a diagram, ideally no longer than 1 page, that works as a quick "snapshot" of the trial. The NIH/FDA template for Phase 2 and 3 trials under an Investigational New Drug (IND) or Investigational Device Exemption (IDE) application asks for this diagram in Section 1.2, Schema. Anthropic includes that template as the file `FDA-Clinical-Protocol-Template.md` in the clinical-trial-protocol skill of its healthcare repository on GitHub.